A provider may serve a model that natively has a 1M context window while accepting only 200K tokens for it. A Claude Desktop session that reaches this model through an LLM gateway and assumes the larger window sees its requests fail past the provider's limit. To have sessions summarize their conversations earlier, the administrator sets the auto-compact window.